A team developing agents on AWS may want to write little code and may also need its agents to reach relevant data and tools securely. Anthropic's financial services guide to building autonomous AI agents points to a different technology for each aim. For building and running agents with minimal code, it names the Strands Agents SDK. For secure access to data and tools, it names the Model Context Protocol, abbreviated MCP.